**Update Bundle Credential with curl**

Update Bundle Credential, a beta Claude API endpoint, can rename a credential of a Claude Tag Bundle in one curl call. A credential here is a secret that the Bundle holds for an outside service. Set `$BUNDLE_ID`, `$CREDENTIAL_ID` and `$ANTHROPIC_API_KEY`, then run:

```bash
curl https://api.anthropic.com/v1/organizations/claude_tag/bundles/$BUNDLE_ID/credentials/$CREDENTIAL_ID \
    -H 'Content-Type: application/json' \
    -H 'anthropic-version: 2026-10-21' \
    -H 'anthropic-beta: experimental-claude-tag-2026-10-21' \
    -H "Authorization: Bearer $ANTHROPIC_API_KEY" \
    -d '{
          "display_name": "Internal billing API"
        }'
```

The `display_name` value is a single line of up to 255 characters.